During a design review, a developer notices that an agent's shell commands and a custom deployment tool would share one machine in a self-hosted Claude Managed Agents (beta) sandbox. Those `bash` commands could open the tool's credentials or its code directly, and a permission policy would not intervene, since it only governs whether the model's call to the tool goes ahead. The fix is to move the tool into a process the sandbox has no route to. That placement is what any custom tool calls for when its policy must be `always_ask` or `auto`.